`client.messages.batches.retrieve(message_batch.id)` in the Anthropic Python SDK fetches the current state of a Message Batch, a group of Claude API requests processed asynchronously. Called in a loop, it serves as the way to wait for completion: break once `processing_status` equals `"ended"`, and otherwise sleep before the next check. Here `client` is an `anthropic.Anthropic()` instance and `message_batch` is the object returned at creation.

```python
import time

while True:
    batch = client.messages.batches.retrieve(message_batch.id)
    if batch.processing_status == "ended":
        break
    time.sleep(60)
```